High-rise window cleaning crews can't work in bad conditions, so their scheduling app should answer "What is the weather in Paris?" with live data. The developer has a function that fetches it, and she planned for one HTTP call to Claude per question.

Tool use in the Claude Messages API takes two calls. Her first request to `https://api.anthropic.com/v1/messages` contains `tools`, which defines `get_weather`, plus the user's question. When Claude responds with a `tool_use` block (its request to call the tool), her code runs the function. A second request to `/v1/messages` then hands the output back: it repeats `tools` and the conversation so far, and ends with this message:

```json
{"role": "user", "content": [
  {"type": "tool_result", "tool_use_id": "toolu_abc123", "content": "72°F and sunny"}
]}
```

Here `toolu_abc123` is the `id` from Claude's `tool_use` block.